**We run an internal dashboard that lists failing tests. I want an "Open in Claude Code" button beside each one. Which URL should the button point at?**

Point it at `claude://code/new`, the deep link intended for "Open in Claude Code" buttons in your own tools. It opens Claude Code inside Claude Desktop (macOS, Windows, or Linux) and prefills the composer, the box where the prompt is typed, from the link's parameters:

```
claude://code/new?q=Fix%20the%20failing%20test&folder=%2FUsers%2Fme%2Frepo
```

In this example, `q` supplies the text "Fix the failing test" and `folder` proposes `/Users/me/repo` as the working directory. Both parameters are optional and must be URL-encoded. Expect a confirmation dialog for the folder, because Claude Desktop treats folders from links as untrusted.